**Two kinds of Agent Skill, compared**

The Claude API offers Agent Skills (folders of instructions, scripts and resources) from two origins. Anthropic manages the pre-built Skills, and developers upload custom Skills to their workspace. Both kinds need the code execution tool and go in the same `container` structure of a Messages API request.

| | Anthropic Skill | Custom Skill |
|---|---|---|
| `type` | `anthropic` | `custom` |
| `skill_id` example | `xlsx` | `skill_01AbCdEfGhIjKlMnOpQrStUv` |
| Version format | A date, such as `20251013` | A generated ID, such as `skver_01AbCdEfGhIjKlMnOpQrStUv` |
| How updates arrive | New versions are released as updates are made | You create a new version when files change |
| Container folder | The Skill's name, as in `/skills/pptx/` | `/skills/` plus the `name` in `SKILL.md` |

For stability with an Anthropic Skill, name an exact dated version. For a custom Skill, `"latest"` follows the most recent version at all times. A script that builds a path from a custom Skill's `skill_01...` ID points at the wrong place, since files are copied to `/skills/{skill-name}/`.

One request can mix both kinds. This Python SDK call pairs the Excel Skill with a custom discounted cash flow (DCF) analysis Skill to produce a financial model:

```python
import anthropic

client = anthropic.Anthropic()
dcf_skill_id = "skill_01AbCdEfGhIjKlMnOpQrStUv"

response = client.messages.create(
    model="claude-opus-5-6",
    max_tokens=4096,
    container={
        "skills": [
            {"type": "anthropic", "skill_id": "xlsx", "version": "latest"},
            {"type": "custom", "skill_id": dcf_skill_id, "version": "latest"},
        ]
    },
    messages=[
        {"role": "user", "content": "Build a DCF valuation model for a SaaS company"}
    ],
    tools=[{"type": "code_execution_20250825", "name": "code_execution"}],
)
```